**FAQ for Messages API developers: who runs a custom tool in Managed Agents?**

These answers apply to Claude Managed Agents, which is in beta and requires the `managed-agents-2026-04-01` beta header. A custom tool is a tool that you define, as opposed to built-in tools such as `bash` or `grep`.

*I already use client tools in the Messages API. Is this the same idea?*
The two are analogous. As with user-defined client tools, your definition states which operations exist and what they return, and the choice of when and how to call them belongs to Claude.

*Does Claude execute my function?*
No. During a session, the agent emits a structured request for the tool. Your code performs the operation and sends the result back to the session, and Claude uses it to continue the task.

*Can the server review a call before my code acts on it?*
Yes. Give the custom tool this setting:

```json
{ "permission_policy": { "type": "auto" } }
```

The server then checks every call to that tool. Because your code is what runs the operation, it must execute only the calls that are allowed. The field is spelled `permissionPolicy` in the Java and PHP SDKs and `PermissionPolicy` in the C# and Go SDKs.

*Is there another place to serve the tool from?*
If a session runs in a self-hosted sandbox, the environment worker is able to serve custom tools from that sandbox. A tool served this way can wrap an MCP server that lives inside your network.